A newly appointed engineering manager must take an AI prototype that acts on its own into production. She is looking for reading that goes beyond demos and worries about building something that the next model release makes obsolete.

Anthropic's guide "Building Effective AI Agents" lists topics that fit. It covers architecture patterns from single agents to multi-agent orchestration, with guidance on matching a problem to the right pattern or patterns. Its technical requirements include API capabilities, tool integration and memory management. It addresses security and compliance frameworks for protecting sensitive data while managing the unique risks of autonomous systems. Two topics speak to her worry: implementation strategies for building teams and infrastructure that scale with model improvements, and future-readiness indicators for building systems that grow more powerful as the underlying models improve without growing more complex.